Connectors, skills and plugins are the three building blocks that make Claude specific to a legal organization, according to Anthropic's guide to Claude for the legal industry. Connectors give Claude access to the firm's matter data. Skills teach it how to complete specific legal tasks in a repeatable way. Plugins bundle skills, subagents (helper agents that Claude delegates to) and connectors into installable packages for a specific practice area.